To show where a company's sales come from, Claude lays out the same revenue from up to three angles when following Anthropic's initiating-coverage skill. A table of 20-30 rows splits it by product or category, and a table of 15-20 rows splits it by geography. A third table, by sales channel, is conditional and appears only when it applies to the company being modeled. These three views make up Step 2 (Model Revenue) of Task 2, Financial Modeling, in the equity-research plugin of the financial-services GitHub repository.